# Worked Example: Closing Two MCP Tunnels, One on Compose and One on Helm

A team is shutting down two MCP tunnels on Claude Platform (research preview). The prototype runs on Docker Compose and was set up through the manual flow. The shared environment runs on Helm and was set up with programmatic access. No compromise is suspected. Both teardowns follow one pattern: stop the stack, archive the tunnel, remove the stored credentials.

## The Compose prototype

```bash
docker compose down
```

The engineer then archives the tunnel from the **MCP tunnels** list in the Claude Console and runs:

```bash
sudo rm -rf data
```

That deletes the private keys and certificates. Because this tunnel used the manual flow, its token was in the shell environment and not under `data/`. A programmatic setup would have kept it at `data/tunnel-token`, which the same command removes.

The team may re-provision the prototype later, so it keeps `config/` and `docker-compose.yaml`. Neither contains secrets, and deleting them would also have been acceptable.

## The Helm environment

```bash
helm uninstall mcp-tunnel -n mcp-tunnel
```

After archiving this tunnel in the Console too, the engineer deletes its Secrets:

```bash
kubectl -n mcp-tunnel delete secret \
  mcp-tunnel mcp-tunnel-token mcp-tunnel-cert \
  --ignore-not-found
```

The command lists three names, although only the first applies here. With programmatic access, the setup component created a single Secret named after the release, `mcp-tunnel`. The other two, `mcp-tunnel-token` and `mcp-tunnel-cert`, are Secrets that an operator creates personally when programmatic access is not used. One command therefore covers both setup flows.